Henrik is about to use an AI assistant on his company's authentication code. Over months of side projects he has clicked "allow" on many things and no longer remembers what he approved.

Claude Code has recommended practices for sensitive code that fit his case. He should audit his permission settings now, and regularly afterward, with this command:

```
/permissions
```

The sensitive repository should get project-specific permission settings. Every suggested change deserves review before he approves it. If Henrik wants additional isolation, he can run the whole Claude Code (local mode) process inside the sandbox runtime or inside a dev container, a secure, isolated development environment.